**Call me cynical, but when a run gets dropped from a chart I assume it was inconvenient. Why is one missing from Anthropic's WideSearch cost-concentration chart?**

The stated reason is a record-keeping gap. That chart, in Anthropic's "Optimizing for cost and intelligence" guide, is costed from per-request billing records for a run of 20 WideSearch web-research problems, 3 runs each, on August 3 to 4, 2026. Of the 60 runs, 59 appear. The remaining one had no cost recorded with its result, so it was excluded.

Its size is disclosed: it was billed $10.91 USD out of a total of $432.31 USD, which leaves $421.40 USD for the other 59 runs.